**Uninstalling `httpx-aiohttp`**

`httpx-aiohttp` has no place in the dependency set of a project upgraded to the `anthropic` Python SDK 1.x, the release in which the Claude API client's HTTP layer moved from `httpx` to the maintained fork `httpx2`. The upgrade from 0.x drops the package. Where a project environment still has it installed, this command removes it:

```bash
pip uninstall httpx-aiohttp
```